**The Intuit QuickBooks Plugin for Claude: an overview**

The Intuit QuickBooks Plugin is listed in the Claude marketplace on claude.com. It brings the everyday bookkeeping and accounting work of QuickBooks Online into Claude: categorizing bank transactions, reconciling accounts, sending invoices and running reports.

*Keeping the books current.* A user connects bank and card accounts, then categorizes and matches transactions as they arrive. Each account can be reconciled to its statement, meaning that the recorded transactions are checked against what the statement shows. The plugin also keeps the chart of accounts (the business's list of ledger accounts), products, customers and vendors up to date.

*Recording transactions.* Invoices and estimates can be created, updated, sent, duplicated and scheduled, and invoices can be set to recur. Bills, expenses, payments, deposits, transfers and journal entries can all be recorded.

*Reporting.* Reports are requested in plain language. Those named on the listing are profit and loss, balance sheet, cash flow, trial balance, general ledger, and aging for Accounts Receivable (A/R, money owed to the business) and Accounts Payable (A/P, money the business owes).

The listing gives accountants a separate direction: "Accountants: use Intuit Accountant Suite [Beta]. Available in the U.S. only."